Signature verification can fail on a genuine Claude Managed Agents webhook if the JSON was parsed and serialized again before the check. Altered bytes break the MAC that authenticates the message, and Flask `.get_json()` and Express `.json()` are both examples of helpers that cause this. The fix is to hand the body, exactly as received, to the beta SDK method `client.beta.webhooks.unwrap()`. A Python Flask handler reads it like this:

```python
raw_body = request.get_data(as_text=True)
event = client.beta.webhooks.unwrap(raw_body, headers=dict(request.headers))
```